The Microsoft 365 and Google Drive connectors play different parts when Claude Cowork builds exec slides from a variance workbook. Microsoft 365 reads the workbook and writes a real .pptx with editable charts and the user's master layout. Google Drive pulls last quarter's deck and the brand template from the shared FP&A (financial planning and analysis) folder. Both are set up in Cowork under Customize → Connectors.